# Self-test: operating the Anthropic Terraform provider

Try each question before reading its answer.

**1. Your root configuration declares the provider correctly. A child module reads one of the provider's data sources and has no `required_providers` entry. What happens?**

`terraform init` fails, since Terraform searches for `hashicorp/anthropic`. The child module needs `source = "anthropics/anthropic"` in a `required_providers` block of its own, and this holds for data sources as much as for resources.

**2. A federation rule targets a service account that needs a new name. Is this an in-place edit?**

No. Renaming replaces the account. Add `lifecycle { create_before_destroy = true }` to it, turn off deletion protection and apply only that, change the name and apply, and finally restore `deletion_protection = true` and apply. The lifecycle setting makes Terraform create the new account and update the rule before archiving the old one.

**3. What determines how you attach an encryption key to a workspace: the key's location or something else?**

The platform used by your provider block determines it, and the key's location does not. In every case, Anthropic must be granted access to the key before it is attached.

**4. Match the platform to its attachment procedure.**

- Attaching checks the key; you declare `anthropic_external_key` and set `external_key_id` on an `anthropic_workspace`. *Claude Platform on AWS.*
- You apply `anthropic_external_key`, then verify and attach the key in the Claude Console. *Claude Models on Google Cloud (Anthropic managed).*
- You apply `anthropic_external_key` by itself, validate the key, and then set `external_key_id` on the `anthropic_workspace`. *The Claude API.*